**How to Turn On and Fill the Desktop Extension Allowlist in Claude Desktop**

These steps are for Owners and Primary Owners of Team and Enterprise plans, the roles that can use the allowlist to manage which desktop extensions their organization has access to.

**Before you start**

Check whether Enterprise policy controls were configured earlier at the user-machine level, because those controls override the in-app allowlist. Two settings matter: `isDesktopExtensionDirectoryEnabled` and `isDesktopExtensionEnabled`. Confirm that neither is set to "false", so the allowlist can populate the available registry.

Consider doing the work during off-hours. Extensions that users have installed can be turned off while you are still configuring the list, and a quiet period minimizes that disruption.

**Enable the allowlist**

1. Open Claude Desktop.
2. Click your initials or name in the lower left corner.
3. Go to Organization settings > Connectors.
4. Switch to the "Desktop" tab.
5. Toggle Allowlist on.

**Add an extension**

1. With the allowlist enabled, open Organization settings > Connectors and select the "Desktop" tab.
2. Click "Browse extensions" to see what is available.
3. Select the extension you want.
4. Click "Add to your team". The extension now appears in your allowlist.

Repeat these four steps for each extension the team needs.

**Remove an extension**

Click the "..." button for the extension and choose "Remove from allowlist."